`GET /v1/organizations/rate_limits`, the beta List Organization Rate Limits endpoint, is called on the Claude API at `https://api.anthropic.com`. The curl command below lists the organization's Messages API rate limits, sending the API key from `ANTHROPIC_API_KEY` as a bearer token in the `Authorization` header. It also sets `anthropic-version` to `2026-10-21`, a header that is optional for this endpoint.

```bash
curl https://api.anthropic.com/v1/organizations/rate_limits \
    -H 'anthropic-version: 2026-10-21' \
    -H "Authorization: Bearer $ANTHROPIC_API_KEY"
```